**Claude never sees a request that breaks async tool rules**

No model call happens when a Claude Messages API request violates one of the named async tool rules, such as sending a `tool_result` with `status: "running"` while `tools` lacks the wait tool. The rejection comes first, so the place to look is the request itself: its `tools`, `messages` and parameters. These rejections arrive as a 400 `invalid_request_error`. Sessions in Claude Managed Agents have their own set of async tool errors, which are described separately.